**Refusal responses: supported platforms and models**

Refusal responses (200 with `stop_reason: "refusal"`) are stable on the Claude API, Amazon Bedrock, Amazon Bedrock (bedrock-runtime), Claude Platform on AWS, Claude Models on Google Cloud (both Anthropic managed and Google managed), and Microsoft Foundry.

Supported models:

- Fable: `claude-fable-5-2`, `claude-fable-5-1`, `claude-fable-5`
- Mythos: `claude-mythos-5-2`, `claude-mythos-5-1`, `claude-mythos-5`
- Opus: `claude-opus-5-6`, `claude-opus-5-5`, `claude-opus-5`
- Sonnet: `claude-sonnet-5-6`, `claude-sonnet-5-5`
- Haiku: `claude-haiku-5-5`